**Q: Does `ShoppingAgent` in commerce-agents rebuild its prompt and tools on every customer message? I assumed it had to.**

No. In the `shopping_agent_runtime` package of anthropics/commerce-agents, `ShoppingAgent` builds the static prompt and the tool array once. The work repeated on each turn is different. First the agent prefetches the profile, the cart and the memory facts. Then it streams the model, executes the model's tool calls concurrently through `shopping_agent.executor`, and yields events for the host application to render.

The split, then, is between a fixed part (the static prompt and tool array, built a single time) and a per-turn part (prefetching, streaming, concurrent tool execution and events). This package is the shopping agent's turn loop on the Messages API.